Dozens of identical agents named "Seating Planner" have piled up in a conference organizer's account. The cause is in the C# request handler, which builds a fresh agent whenever an event manager asks for a floor plan.

In Managed Agents (beta, under `client.Beta`), an agent is persistent. The application creates it once and afterwards refers to it by ID. The recommended route is to define agents and environments as version-controlled files and sync them with `ant apply`. When they must be created in code, `client.Beta.Agents.Create` and `client.Beta.Environments.Create` run during setup and the returned IDs are saved. The handler then only starts a session with the saved values:

```csharp
var session = await client.Beta.Sessions.Create(new()
{
    Agent = savedAgentId,
    EnvironmentID = savedEnvironmentId,
});
```

Here `savedAgentId` and `savedEnvironmentId` are the stored IDs.